A freelance developer named Tomás is fixing a checkout page for a small bakery. Each time he tests a change, he opens a browser, notices that something is broken, and types out a description of it for his coding assistant. The back-and-forth takes longer than the fixes do.

Claude Code on desktop removes that step. Since an update Anthropic announced on February 20, 2026, it can start dev servers (local servers that run an app during development) and preview the running app directly in the desktop interface. Claude views the webapp's UI, reads the console logs, catches errors and keeps iterating. Because Claude sees the page and the logs itself, Tomás doesn't have to switch to a browser and manually describe what he is seeing.